For a sandbox trial of a climbing gym's route-review digest, a developer exports a different workspace ID before starting the job. The job ignores the export and keeps working in the main workspace of the Claude API organization.

The cause is the loaded configuration profile, a named file under `<config_dir>/configs/` that the Anthropic SDK and the `ant` CLI both read. Its contents include this line:

```json
"workspace_id": "wrkspc_..."
```

A field that a loaded profile sets explicitly is never overridden by an environment variable. Variables only fill in what the profile leaves out, so `ANTHROPIC_WORKSPACE_ID` supplies `workspace_id` only when the active profile has none.

Two fixes are open. The developer can drop `workspace_id` from the profile and let each run provide `ANTHROPIC_WORKSPACE_ID`, or write a second profile holding the sandbox's `wrkspc_...` ID and select it with `ANTHROPIC_PROFILE`.